**Q: Do I pass the whole agent object when opening a Claude Managed Agents session in PHP, or something smaller?**

You pass a reference. The session points to an existing agent by ID and version, and to an existing environment by ID:

```php
$session = $client->beta->sessions->create(
    agent: ['type' => 'agent', 'id' => $agent->id, 'version' => $agent->version],
    environmentID: $environment->id,
    asyncTools: ['type' => 'enabled'],
    title: 'Quickstart session',
);
echo "Session ID: {$session->id}\n";
```

`$agent` came from `$client->beta->agents->create()` and `$environment` from `$client->beta->environments->create()`, all in the PHP SDK's `beta` namespace. Mind the spelling of `environmentID`. The `agent` argument also accepts `$agent->id` alone or the typed `BetaManagedAgentsAgentParams::with(id: $agent->id, version: $agent->version)`. The new session's ID is `$session->id`, which you need for sending messages and streaming events.